Cox Communications runs primarily on Amazon Web Services (AWS), and its side-by-side comparisons on its own use cases confirmed Claude as its default model. Eric Pace, who leads Cox's AI Center of Excellence, said, "If you're going to work in AWS, use Anthropic by default," explaining that the outputs are more aligned to Cox's business problems and its responsible AI principles. The June 29, 2026 Claude case study adds that for this 128-year-old family business, the responsible-AI focus mattered as much as performance.